Someone who wants text to paste into future AI sessions can have an assistant write the first version. The steps are to start a conversation with Claude (any AI assistant also works), state that one is a builder seeking a reusable context document for later collaboration, supply one's self-reflection notes about product, role and AI use, and request the draft. Claude Academy's "AI Fluency for builders" course uses this procedure in Part II of its builder brief exercise.